Streaming strict tool calls on the Claude API require a check before execution. The call's content block can stay open with its input cut short, so a client should run the tool only when the response's stop reason is `tool_use`. A block that was left open should not be sent back in the next request. This caution matters with fine-grained tool streaming (`eager_input_streaming`) turned on as well.